A comic book distributor's moderation service already serves several internal apps, and its replies include a rule name and a version number. The shared web server also gzips responses, sets a session cookie and forwards old paths to new ones. Can the same service answer Anthropic about employee prompts to Claude?

Under Inference hooks, available only to Claude Enterprise organizations, the additional fields are harmless. Anything beyond `action`, `deny_reason` and `reference_id` is ignored:

```json
{
  "action": "allow",
  "rule": "none",
  "scanner_version": 12
}
```

The web server settings need more care. The verdict body must be uncompressed, so gzip has to be off for this route, and Anthropic reads at most 64 KiB of the body. Redirects are not followed, which means the configured URL must answer directly. Cookies are ignored, so nothing can depend on the session cookie coming back.